**The Desktop Extension Allowlist in Claude Desktop**

Desktop extensions are add-ons for Claude Desktop, packaged as MCP Bundles (MCPBs, with the `.mcpb` file extension) and offered through an in-app registry. An organization that wants to decide which of them its members may use does so with the desktop extension allowlist. The feature belongs to Team and Enterprise plans, where it is available to Owners and Primary Owners.

The allowlist starts out disabled. Nothing switches it on automatically, so until an Owner enables it by hand, every user in the organization can reach every desktop extension in the registry. Enabling it reverses the default: all desktop extensions are blocked, and the Owner then adds only those that the team needs.

Activation affects extensions that people already have. The Claude desktop app turns off each installed extension that is missing from the allowlist. It does not uninstall them. They remain installed, and the user sees a message naming the ones that were turned off.

Activation also narrows how extensions arrive. A user can't install a new desktop extension unless it is on the allowlist. The sanctioned in-app registry becomes the only place to download from, and dragging or clicking an MCPB file to install it no longer works.

One limit marks the edge of this control. The allowlist governs which extensions are installed and turned on, but it does not guard against an individual tampering with local MCP file contents once an extension has been installed.